**Q: I'm new to startup research. If I look up a company through Harmonic in Claude, what will the profile tell me?**

The Harmonic listing in the Claude marketplace says you get detailed company profiles, and it names four things they include: funding, location, founders and network connections. So a profile covers the company's financing, where it is, who founded it, and network links to it. Harmonic works from its proprietary data, which the listing says spans millions of companies and the people behind them. Company-related tools on the listing include `enrich_company`, `get_companies_by_id` and `get_company_user_connections`.